`archivedAt()` is the accessor on the object that the Java SDK returns when a Claude Managed Agents agent is archived. It yields an optional value, so code unwraps it before use, for example with `orElseThrow()`. The archive operation itself is the beta method `client.beta().agents().archive`, which takes the ID of the agent.

```java
var archived = client.beta().agents().archive(agent.id());
System.out.println("Archived at: " + archived.archivedAt().orElseThrow());
```